During code review, Samir notices that a teammate's script compares two fields in the reply it gets after clearing Claude's data for a Slack channel, and raises an alert if they differ. The teammate added the check because he could not tell which of the two was the real identifier.

The comparison is unnecessary. The Claude API's beta Remove Slack Channel endpoint for Claude Tag, `DELETE /v1/organizations/claude_tag/slack_channels/{id}`, returns a `BetaClaudeTagDeletedSlackChannel` object confirming the removal, and both `slack_channel_id` and `id` in it hold the removed channel's identifier. The `id` field is deprecated. `slack_channel_id`, a string starting with `slch_`, is the one to use, and it always has the same value as `id`. Samir asks for the check to be dropped and for every read of `id` in the response to become `slack_channel_id`.